Staff at an architecture studio keep creating projects in Claude Desktop on 3P without recording which commission the work belongs to. The office manager has sent three reminder emails, and the habit hasn't changed.

A usage tag (beta, Claude Desktop 18.57950.1 or later) can make the step mandatory. A tag is a label that the administrator defines in the `usageTags` setting and users fill in, so the studio can see what work costs. Setting the optional `required` field to `true` means users must fill in the tag to create a project:

```json
{
  "usageTags": [
    { "name": "job_number", "required": true }
  ]
}
```

The `name` can be up to 64 letters, digits, dots, hyphens, and underscores. A space isn't among those characters, so the studio writes `job_number` or `job-number` instead of "job number".